**Usage monitoring in Claude Code**

Usage monitoring is the Claude Code capability that exports data about sessions, tools, and tokens through OpenTelemetry. It is available on all API providers, meaning the services through which Claude Code connects to Claude. An administrator can use it whether the organization deploys through Claude for Teams or Enterprise, Claude Console, Amazon Bedrock, Google Cloud's Agent Platform, or Microsoft Foundry.